**Q: We've got live conversations on Claude Sonnet 5.6 and on a few Claude Fable versions. After moving them all to Claude Opus 5.6, does the earlier reasoning come along?**

It depends on the model each conversation started on. The Claude Sonnet 5.6 ones keep their reasoning. Claude Opus 5.6 picks up reasoning from Claude Opus 5.5, Claude Sonnet 5.6, Claude Haiku 5.5, and earlier models in those three classes.

The rule is narrower for Claude Fable and Claude Mythos models. Only Claude Fable 5.2 and Claude Mythos 5.2 pass their reasoning to Claude Opus 5.6, so check which Fable version each conversation ran on.

Whatever the origin, keep sending the complete history. The API drops thinking blocks that Claude Opus 5.6 can't read and doesn't charge for them.